**We export both kinds of session transcripts through the Compliance API. I planned capacity as if they all draw on just the 600-per-minute pool. Did I miss anything?**

You missed one budget. For local sessions, which run on users' machines, your plan is right: the local session endpoints count only against the shared limit of 600 requests per minute per parent organization.

Remote sessions, which run in the cloud, have an extra constraint. Their endpoints count against the shared limit and also carry a second request budget on top of it. That second budget is keyed to your parent organization as well, so spreading calls over more keys under the same parent doesn't enlarge it. A remote session call can get a 429 from this budget even when the shared limit has room.